**Choosing How an MCP Tunnel Host Authenticates: A Decision Guide**

MCP tunnels on Claude Platform are in research preview, and access is requested at claude.com/form/mcp-tunnels. Claude Enterprise customers have separate MCP tunnels documentation. Once you have access, a Docker Compose deployment begins with one choice: how the host authenticates to the Tunnels API.

*Does the host have an OIDC identity provider?* A cloud VM metadata server or SPIFFE qualifies. If one is present, choose programmatic access, the recommended path. A container called the setup component then authenticates through Workload Identity Federation, fetches the tunnel token, generates a certificate authority (CA) and server certificate, and registers the CA with Anthropic. If the host has no such provider, take the manual path.

*With programmatic access, who creates the tunnel?* There are two options:

- You create it in the Claude Console with **Set up programmatic access** turned on, and pass its ID as `TUNNEL_ID=tnl_...`.
- The setup component creates it because `TUNNEL_ID` is unset. In this case you create the federation rule yourself on the Workload identity page, `platform.claude.com/keys/workload-identity`.

Either way, write down the federation rule ID (`fdrl_...`) and your organization ID.

*What does the manual path involve?* It always begins with a tunnel created in the Console. You copy the tunnel token from the Console, produce the CA and server certificate on your own, and register that CA in the Console. Docker and Docker Compose are needed on both paths, but the manual one also needs `openssl` at version 1.1.1 or later.